**Adaptive thinking is the default on Claude Haiku 5.5**

Adaptive thinking, used with the effort parameter, is the thinking mode that Claude Haiku 5.5 (released October 7, 2026) supports, and it is active without being requested. A response can therefore open with `thinking` blocks. The text of those blocks is omitted unless the request sets `thinking.display` to `"summarized"`. Manual extended thinking, the mode configured with `budget_tokens`, can return a 400 error on Claude Haiku 5.5, which matters for code carried over from Claude Haiku 4.5.